**Claude ran `web_search`, yet my local OpenTelemetry exporter shows no tool span. I expected the SDK to log every tool.**

The SDK doesn't emit that one, because the Claude API ran the tool. Server tools such as `web_search`, and tools from the Managed Agents prebuilt toolset such as `bash`, get an `anthropic.tool_use <name>` span that is an API span only. On the Messages API it sits under the request's SERVER span, and in a Managed Agents session it sits under the turn span.

API spans never pass through your process. To receive them, register a destination once in the Console: your backend's OTLP (OpenTelemetry Protocol) HTTPS endpoint and auth header. These spans are in beta and available on the Claude API only, not on Amazon Bedrock, Google Vertex AI, or Microsoft Foundry.